Among the features available with Claude Mythos 5.2 is fast mode. It applies to Messages API requests and produces the model's output faster. The cost is premium pricing. Since Mythos 5.2 is restricted to organizations verified through Anthropic's verification programs, fast mode on this model is relevant only to those organizations.